No closing agent turn comes for a dynamic workflow run that ended because its Claude Managed Agents (beta) session was archived or terminated. Such a run gets no ending notice and no turn, and `session.status_terminated` follows instead. A client reading the stream stops as soon as that event arrives, with `break` in Python or `break loop` in TypeScript. The contrast with the idle exit is visible in Python, where `open_runs` is the set of unfinished run IDs:

```python
case "session.status_idle":
    if not open_runs and event.stop_reason.type == "end_turn":
        break
case "session.status_terminated":
    break  # no check of open_runs or of a stop reason
```